Shared context poisoning exploits reused or shared contexts in multi-tenant environments. According to Anthropic's guide "Zero Trust for AI Agents," attackers inject data through normal interactions, and that data influences later sessions. A new user session may inherit the poisoned context, leading to misinformation, unsafe code execution or incorrect tool actions by the AI agent.